Two hundred messages into a wedding-speech drafting session, the app's backend holds a fresh summary from Claude and has to decide where it goes. The summary is the signed `compaction` block returned by on-demand compaction on the Claude API (beta `compact-2026-09-04`). The first request sent after the block arrives adopts it. That request removes from the front of the history exactly the messages the compaction request carried, and puts the block first as an `assistant` message of its own. In Python:

```python
# sent: the messages the compaction request carried
# block: the compaction block from its response
history = [{"role": "assistant", "content": [block]}] + history[len(sent):]
```

The API also accepts the block as the first content block of the first kept message. In either form, the `compact-2026-09-04` header goes on every request that carries the block.